**Removing Git worktrees while keeping Code conversations**

A developer using Claude Desktop on third-party (3P) can recover the space that Git worktrees occupy and still keep the Code sessions and conversations behind them. Git-ignored files go with each worktree, and uncommitted changes are lost permanently once the developer accepts the confirmation prompt that appears for them. Some worktrees are never offered: those of running or open sessions, and any that the app can't remove safely. The selection is made from the list of Code sessions in the **Storage** window.